**The `for ... in runner` loop and its `ValueError` guard**

The `for ... in runner` loop is where a streaming tool runner from the Claude API's Python SDK (beta, `client.beta.messages.tool_runner` with `stream=True`) gets consumed, and it needs a `try`/`except ValueError` around it. If a tool's input cannot be parsed, the runner does not invoke your function at all. Instead the exception appears as you iterate that turn's stream.

```python
try:
    for stream in runner:
        for event in stream:
            print(event.type)
except ValueError:
    ...  # restart with a new runner
```